A logistics company's operations head needs the route-planning work that a departed analyst did in Claude. The analyst was removed from the organization two weeks ago, and colleagues can no longer open her chats. He asks the IT administrator whether removing her wiped it all.

The tool for this is a data export. In a Claude Team or Enterprise organization, a removed user's data is still included in any export run by the organization's Primary Owner. The administrator passes the request to the Primary Owner, who runs the export.

One condition applies specifically to Enterprise organizations: the removed user's data remains subject to any custom data retention settings that have been configured. The company is on Enterprise, so the administrator also checks what retention settings it has in place.